Plug-ins for a smart-home hub get installed while the owner is still chatting with its assistant, and each brings a function that nobody had defined when the chat started. The developer has been restarting the conversation after every install.

Mid-conversation tool changes, in beta on Claude Platform, remove the restart. Supplying the new tool definition itself is a change by value, which needs beta `inline-tools-2026-09-15`. That value also covers changes by reference, and it is listed for the Claude API, Claude Platform on AWS, Claude Models on Google Cloud (Anthropic managed) and Microsoft Foundry.

The other value, `mid-conversation-tool-changes-2026-07-01`, covers changes by reference, so it doesn't fit the plug-in case. The hub needs a model that supports mid-conversation system messages, such as Claude Opus 5.5; Claude Sonnet 5 doesn't. On Amazon Bedrock, the docs say tool changes don't work through InvokeModel.